**Q: If my AI app talks to three MCP servers, does one client juggle all three connections?**

No, it takes three clients. The Model Context Protocol (MCP) follows a client-server architecture in which the MCP host, which is the AI application, establishes connections to one or more MCP servers. It does this by creating one MCP client for each MCP server, and each client maintains a dedicated connection with its corresponding server.

Take a host that connects to a local filesystem server, a local database server and the remote Sentry server. That host creates one client for the filesystem server, a second for the database server and a third for Sentry. The job of coordinating and managing those clients falls to the host.